Each time a neuroscience technician tweaks one step of an analysis, he reloads a large dataset and waits. He also loses afternoons installing packages and hand-writing job files for the department's shared machines.

Claude Science, Anthropic's research product in Claude, takes on these chores. It builds and manages the environment each analysis needs, whether on a laptop, a Linux box or an HPC (high-performance computing) login node. It writes batch scripts, the files that describe jobs to run, then submits and manages those jobs on the user's own machine or on a remote compute cluster. Variables, dataframes and loaded models stay in memory across the whole analysis, which Anthropic says keeps iteration fast. For the technician, the dataset he loaded earlier in the analysis remains available while he adjusts later steps.